"Searching the web is only reading, so why would it be risky?" asks a developer whose agent advises greenhouse growers on pests. He is deciding which capabilities deserve scrutiny now that growers can send in their own notes.

Claude Managed Agents (beta) has eight built-in tools, and five count as powerful: `bash`, `write`, `edit`, `web_fetch` and `web_search`. The web tools belong there because data can leave through them. A fetched URL can carry data to its site, and a search query can contain data the agent handles. The remaining three, `read`, `glob` and `grep`, read files in the sandbox.

His review has to go past the built-ins. MCP tools and custom tools are powerful when they write or send data, and so is any tool that uses a credential. Text written by outsiders can tell the agent to use any of these.